League uses a Claude skill to complete vendor security risk assessments in 15 minutes, work that used to take multiple weeks, according to Anthropic's case study on the healthcare company. Of the last 53 assessments at the time of the case study, 49 were validated as safe by Claude and then signed off by a human. Response times for League's security team fell from more than 3 weeks to a few hours.